`extraEnv` appears under both `setup` and `tunnel.client` in the Helm values of a Claude Enterprise MCP tunnel, and each list takes the forward proxy's address as `HTTPS_PROXY`. Merge this into `values.yaml`, reusing keys that already exist, such as `tunnel`:

```yaml
setup:
  extraEnv:
    - {name: HTTPS_PROXY, value: "http://proxy.example.corp:3128"}
tunnel:
  client:
    extraEnv:
      - {name: HTTPS_PROXY, value: "http://proxy.example.corp:3128"}
```

If Argo CD manages a running stack, keep automated sync off until you have verified the result.